# Decision Guide: Hire or Deprioritize, Using the capacity-plan Skill

Deciding whether to hire or to deprioritize work is one of the stated uses of the capacity-plan skill in the Operations plugin of Anthropic's knowledge-work-plugins repository. The others are preparing for quarterly planning, putting numbers on a team that feels overallocated, and testing whether upcoming projects fit the available people.

**What does the decision need as input?** The `/capacity-plan` skill requests the team's size and roles, its current workload (either an upload from a project tracker or a description), next quarter's upcoming work, and constraints, including budget, hiring timeline and skill requirements.

**Where is the shortfall?** Look at the Upcoming Demand table in the output. For each project or initiative it gives a start date, an end date, the resources needed in FTEs (full-time equivalents), and a mark showing whether the work is covered or a gap. The Bottlenecks section then names any skill or role that is oversubscribed and any time period with a crunch.

**What are the options?** The template frames recommendations as one of four moves: hire, contract, reprioritize or delay. A specific action follows in the list.

**What happens under each choice?** The Scenarios table sets three paths side by side:

| Scenario | Outcome |
|---|---|
| Do nothing | [What happens] |
| Hire [X] | [What changes] |
| Deprioritize [Y] | [What frees up] |

The do-nothing row supplies the baseline against which hiring and deprioritizing can be compared.